The Claude Messages API browser toolset (`browser_toolset_20260801`) has twelve click, mouse and scroll members: `left_click`, `right_click`, `middle_click`, `double_click`, `triple_click`, `left_click_drag`, `left_mouse_down`, `left_mouse_up`, `mouse_move`, `hover`, `scroll` and `scroll_to`. Any of them can be given overrides in the toolset's `configs` object, under a key equal to the member's name. Keys that are absent leave the corresponding member on its defaults.